**Habit had me checking the renewed cert against the `ca.crt` we've always used. Is that right during a CA change? We run two installs of a Claude Enterprise MCP tunnel with our own server certificate.**

Switch files. The renewed server certificate comes from the new certificate authority (CA), so the new CA's `ca.crt` is the one to check it with. That's the file you saved in a new directory when you created the CA.

The renewal also has to happen on both installs, after an Owner has helped you add the new CA to the tunnel. An install that's left out still uses the old CA, and its requests fail immediately when that CA is revoked, until an Owner adds it again or you replace it.